# Troubleshooting: a federation rule is missing from the list

**Applies to:** the List Federation Rules endpoint in the Claude API's beta organization endpoints, `GET /v1/organizations/federation_rules`.

**Symptom:** You know that a workload identity federation rule exists in your organization, but it does not appear in the response's `data` array.

**Cause 1: The rule is archived.** Archived rules are left out of the list by default, because the boolean query parameter `include_archived` defaults to false. Repeat the request with `include_archived=true`:

```bash
curl "https://api.anthropic.com/v1/organizations/federation_rules?include_archived=true" \
    -H 'anthropic-version: 2026-10-21' \
    -H "Authorization: Bearer $ANTHROPIC_API_KEY"
```

If the rule now appears, look at its `archived_at` and `archived_by_actor_id` fields. The example response for this endpoint shows that pair alongside two similar pairs: `created_at` with `created_by_actor_id`, and `updated_at` with `updated_by_actor_id`.

**Cause 2: The rule is on a later page.** A response holds one page of results. Check `next_page`. When it contains a string, send that string back unchanged as the `page` query parameter to fetch the following page. The cursor is opaque, so do not parse it or build one yourself. You have seen every result only once `next_page` comes back null.

**A different symptom: the credential is not accepted.** Check what `$ANTHROPIC_API_KEY` holds. This endpoint does not accept Admin API keys. It needs an OAuth access token with the `org:admin` scope, which comes from `ant auth login --scope org:admin` or from a workload identity federation rule.